**Q: Buyer rejected every bid, or sent it out again. What happens to the outside-processing line in claude-for-manufacturing?**

No sourced line is created. The plugin's supplier-bid contract gives the selection record, which captures the buyer's stated decision, a `decision` field with four values: `award`, `split_award`, `no_award` and `rebid`. For `no_award` or `rebid`, the `quote-build` skill leaves the outside-processing line exactly as it would have been if the sourcing event had never taken place, and the line states that the event is open. None of the bids from that event become a sourced price on the quote while the decision stands at either of those two values.